**Q: So if I hook QuickNode up to Claude, I can check logs, usage and billing there too, right? What are those tools called?**

That's correct. The QuickNode connector in the Claude marketplace provides five tools for monitoring and billing. Logs are covered by `list-endpoint-logs` and `get-endpoint-log-details`, the first for listing an endpoint's logs and the second for getting log details. Endpoint metrics come from `get-endpoint-metrics`, RPC usage from `get-rpc-usage`, and billing information from `get-billing`. QuickNode's listing describes these abilities as monitoring logs and usage and handling billing visibility, both from natural language. All five tool names begin with `list-` or `get-`.